Take a job on Claude Fable 5.2 that consumes 10 million input tokens and produces 2 million output tokens. At the base rates of $8 and $40 per million tokens, it costs $80 plus $80, or $160. The same tokens come to $80 in total when the 50% discount applies, with input and output each cut in half. Sending the requests through the Batch API earns that discount.